**Q: Orchestrator-subagent or agent teams? Both have a coordinator handing out work.**

A: The deciding question is how long workers need to maintain their context, according to Anthropic's April 10, 2026 post "Multi-agent coordination patterns." Orchestrator-subagent suits short, focused subtasks with clear outputs. In the post's code review example, each check runs its analysis, generates a report and returns within a single bounded invocation. Agent teams, whose workers stay alive across assignments, suit sustained, multi-step work. In a codebase migration, each teammate grows familiar with its service's dependency graph, test patterns and deployment configuration. When subagents need to retain state across invocations, Anthropic says agent teams are the better fit.